Sometimes reviewers agree that flagged messages are a violation but can't match them to a category such as `cyber`. It may be tempting to label the category `undetermined`, yet that value returns a 400 error, and so does `benign`. The accepted fallback is `other`. It goes in `policy_categories`, which takes between one and four confirmed categories whenever `determination` is `violation` in a response sent through the beta Safety Cases API. Once accepted, the response closes Anthropic's Safety Case for good.

```json
{
  "determination": "violation",
  "policy_categories": ["other"]
}
```